Handling errors gracefully, as applied to tools in the Claude API, has a concrete goal: letting Claude adapt after a failure. When a tool that the application runs on Claude's behalf does not succeed, the application sends Claude a message that explains what went wrong. A `get_weather` call that cannot resolve its input might report "No city matched 'Springfeld'; provide a city and state." With that detail, Claude can correct the location or take a different approach.